Files, prompts and URLs are the three places where a credential must never be put when Claude sets up a connection to a business owner's tool. The approved destination is the credential storage that the platform itself provides, and this applies regardless of which kind of credential is involved. Anthropic states this rule in gotchas.md, the failure-mode reference for the build-connector skill in its Small Business plugin.